**Key and workspace in a single pull request on the Claude API?**

*Reviewing a colleague's change to our Anthropic Terraform config. It adds an `anthropic_external_key` and sets `external_key_id` on the workspace together. Our provider block uses the Claude API. Approve?*

Ask them to split it. On the Claude API, the encryption key is attached in stages:

1. Grant Anthropic access to the key.
2. Apply the `anthropic_external_key` resource on its own.
3. Validate the key.
4. Set `external_key_id` on the `anthropic_workspace`, and apply.

The first change should therefore contain only the key resource, and the `external_key_id` line waits until validation is done. Review that second change closely: after the key is attached, you can't detach it from the workspace or replace it with another one.